**Turning on tool search only at 10% of the context window**

You can have the Claude Agent SDK load tool definitions upfront while they are small and switch to on-demand discovery when they grow. The switch point is reached when the deferrable definitions amount to 10% of the model's context window. Dropping back under that mark doesn't necessarily reverse it, since tool search can remain active within that conversation. To get this threshold behavior, set the `ENABLE_TOOL_SEARCH` environment variable to `auto`.